**I'm writing a reusable reporting script for clients on different Claude setups. Where might the analytics endpoints return only part of the picture?**

Two setups need special handling in the Usage and Cost Analytics API. On Claude Platform on AWS, a single request covers the workspaces of one region. Your script has to query each region the client's code uses and add the results together. On a seat-based Claude Enterprise plan, `/v1/organizations/analytics/usage` and `/v1/organizations/analytics/cost` both reflect usage credits only, so label those figures accordingly. Claude Enterprise organizations also can't split reports by API key, workspace or service tier, which means any per-key, per-workspace or batch-share section of the script should be skipped for them.